API version 2026-10-21 is sent by default by eight new major releases that Anthropic listed in its changelog. Seven are client SDKs (software development kits): Python SDK 2.0.0, TypeScript SDK 1.0.0, C# SDK 13.0.0, Go SDK 2.0.0, Java SDK 3.0.0, PHP SDK 1.0.0 and Ruby SDK 2.0.0. The eighth is ant CLI 2.0.0, the new major version of the ant command-line interface.